**If I hand Claude a long task and shut my laptop, it keeps running, right?**

Yes, that is right for the unified Claude experience on Claude Enterprise, which combines chat and Claude Cowork. Agentic work there, meaning tasks where Claude runs code or works with files, takes place in a cloud environment that Anthropic manages. Since the work runs in the cloud, closing your laptop doesn't stop it. You can pick it up afterward on the web, on desktop, or on mobile, so a task started at your desk can be continued from your phone.